**Briefing for Data Stewards: The DataHub Plugin for Claude**

**What it is.** The Claude marketplace on claude.com lists DataHub as a plugin that can be added to Claude. Its tagline reads "Connect AI agents to enterprise data & context," and the product behind it is DataHub's MCP server, which provides tools that AI agents use to work with an organization's data. This briefing covers three areas relevant to people who look after a data catalogue: lineage, labelling and proposals.

**Lineage.** According to DataHub's listing, the server traces lineage, meaning how data connects from origin to destination, for tables and also for individual columns. Two tools carry the word in their names: `get_lineage` and `get_lineage_paths_between`.

**Labelling at scale.** The server does more than read. The listing says that it can apply tags, glossary terms, owners and descriptions at scale. The tools for editing this metadata include:

- `add_owners`
- `add_related_terms`
- `add_structured_properties`
- `add_tags`
- `add_terms`
- `remove_domains`

**Proposals and lifecycle stages.** A separate set of tools deals with proposals. Two are named for making them, `propose_create_glossary_term` and `propose_lifecycle_stage`. One, `list_pending_proposals`, is named for listing those that are pending, and `accept_or_reject_proposals` is named for deciding them. The tool `list_lifecycle_stages` completes the set.

**Scope of the listing.** The marketplace page gives a short description of the server's capabilities followed by tool names. It does not explain the individual tools, so the groupings in this briefing rest on those names and on the capability statements.